**`thread_not_found` right after a replay**

`thread_not_found` is the 404 code that the Claude API returns when it can no longer continue a message thread (beta). The SDK thread helper answers it with a replay, meaning a new create request holding the full conversation. If the first continue request after that replay gets `thread_not_found` again, the API might be unable to store the conversation. A helper created with `unsupported_request_behavior` set to `continue_unthreaded` stops using `thread` at that point. Any other helper goes on replaying on every turn.